**Create a plugin with Claude**

"Create a plugin with Claude" makes a Claude plugin from a conversation. A plugin is normally a folder of files that an author writes: a manifest at `.claude-plugin/plugin.json` along with components such as skills, commands, MCP connectors, and agents. This option is meant for a person who wants a plugin for their own use and prefers not to write those files.